**`._request_id`, `.request_id` and `.withResponse()` in the Anthropic TypeScript SDK**

`._request_id` is a property that the Anthropic TypeScript SDK (anthropic-sdk-typescript) added to object responses in version 0.33.0, released on 2024-12-17. Streams got their own `.request_id` getter, spelled without the leading underscore, in version 0.35.0 (2025-01-21), which also added `.withResponse()` on streams and beta message streaming helpers. Version 0.36.0 (2025-01-23) exposed a `response` property on streams as well.